A developer preparing to run a hands-on training session on agent systems wants an example of how to judge an agent's finished research work, beyond checking that it ran. The Research Desk, workshop sample code in Anthropic's GitHub repository anthropics/cwc-workshops, offers one. This equity research desk, built on Claude Managed Agents, dispatches one filing analyst agent per stock ticker to read SEC filings, and each analyst is graded by an outcome rubric.

That rubric lives in `research-desk/prompts/analyze_rubric.md` under the title "Rubric: filing analysis for {ticker}". Its instruction is "Grade each criterion independently against the deliverables." There are five criteria:

1. Scorecard delivered
2. Numbers are grounded
3. Risk work is comparative
4. Memory note written
5. Honest uncertainty

Each criterion is judged on its own, so an analyst's scorecard file, figures, risk comparison, memory note and stated caveats are assessed separately.